A continuous-improvement analyst has a row with a quantity but no unit beside it, and another row whose timestamp gives no hint of its time zone. She wants to know whether to discard them.

Neither is discarded under the consolidated dataset contract of the claude-for-manufacturing plugin, published in anthropics/claude-plugins-official. Both cases degrade, which means the skill reading the joined workbook keeps going within a limit.

When `uom`, the unit of measure, is absent, the skill reports the quantity, refuses to aggregate it and says why. The contract never allows a unit to be inferred.

The `as_of` column is a timestamp with zone recording when the originating system recorded the row, not when it was read. If `as_of` cannot be resolved to a zone, the row remains usable for counting and is not usable for correlating, so the analyst can tally it but cannot line it up against other events.